Connecting one Access Transparency event to the root of your organization's Merkle tree requires the sibling hashes along the way, called the audit path. The Compliance API's beta inclusion endpoint, `GET /v1/compliance/transparency_log/inclusion`, supplies them base64-encoded, with the leaf end first and the root end last. The event bytes come from elsewhere: use the ones the Activity Feed served you, and test the proof against those. In the `transparency_log_inclusion_proof` JSON, the audit path is the `hashes` field.